With the issuer registered and a service account created, the developer of an auction-lot description service is unsure how the last piece should look: the record that lets one production AWS role call Claude.

That record is a Workload Identity Federation rule. This complete example, `prod-inference`, accepts AWS STS tokens from the IAM role `inference-worker`:

```json
{
  "name": "prod-inference",
  "issuer_id": "fdis_...",
  "match": {
    "subject_prefix": "arn:aws:iam::123456789012:role/inference-worker",
    "audience": "https://api.anthropic.com"
  },
  "target": { "type": "service_account", "service_account_id": "svac_..." },
  "workspace_id": "wrkspc_...",
  "oauth_scope": "workspace:developer",
  "token_lifetime_seconds": 600
}
```

The `match` object checks the role ARN in the token's `sub` claim and the audience passed to `GetWebIdentityToken`. The `target` names the Anthropic service account that the role maps to. The scope is `workspace:developer`, and the token lifetime is 600 seconds. The developer swaps in real IDs and the exact ARN of the service's own role.